**Case study: Anthropic's PDF skill and non-fillable forms**

In March 2026, Anthropic used its own PDF skill to illustrate what evals do for an Agent Skill.

**The problem.** The PDF skill previously struggled with non-fillable forms. Such a form has no defined fields, so Claude had to place text at exact coordinates with nothing to guide it.

**The method.** In skill-creator, Anthropic's tool for skill authors, evals are tests that check whether Claude does what the author expects for a given prompt. Writing one takes test prompts, any files those prompts need, and a description of what good looks like. Skill-creator reports whether the skill holds up against them.

**The outcome.** Anthropic reported that evals isolated the failure on non-fillable forms. It then shipped a fix that anchors positioning to extracted text coordinates.

**The kind of skill this resembles.** Anthropic describes a category called capability uplift skills and gives its document creation skills as examples. These help Claude do something that the base model either can't do or can't do consistently. They work by encoding techniques and patterns that produce better output than prompting alone.

**What the evals are for after a fix.** Anthropic names catching quality regressions as one of two important uses of evals. Models and the infrastructure around them evolve, so a skill that worked well last month might behave differently today. Running the evals against a new model gives an early signal that something has shifted, before the change affects a team's work.